**If I wipe the company-wide install setting on a plugin, I assume its group overrides get wiped along with it?**

They stay. Deleting the `organization` target in the Claude Enterprise Plugins API, with `DELETE /v1/organizations/plugins/{plugin_id}/installation_settings/organization` and the `write:plugins` scope, removes only the organization-owned plugin's own organization-wide setting. Every group setting remains as it was.

What changes is where the organization-wide value comes from. The plugin goes back to inheriting the default of its marketplace, and `organization_installation_preference_inherited` becomes `true`. The link is live, so later changes to the marketplace default carry over to this plugin too. To clear group settings as well, delete each one separately by its `rbac_group_` ID.